Connecting to Zoom's meeting search, asset and recording tools over MCP (Model Context Protocol) is best done with Streamable HTTP, the recommended transport, at `https://mcp-us.zoom.us/mcp/zoom/streamable`. A fallback over SSE (Server-Sent Events) is available at `https://mcp-us.zoom.us/mcp/zoom/sse`. These two URLs belong to the main Zoom MCP server, and the `zoom-mcp` skill in the Zoom plugin for Claude documents them.